`AGENT_RUNTIME_ARN` has a hardcoded fallback in `bedrock_entrypoint.py`, part of Anthropic's archived riv2025-long-horizon-coding-agent-demo. The fallback points at the original author's account and runtime ID, and it appears in three places. The repository's LEARNINGS.md shows the pattern with placeholders:

```python
agent_runtime_arn = os.environ.get(
    "AGENT_RUNTIME_ARN",
    "arn:aws:bedrock-agentcore:<REGION>:<ORIGINAL_ACCOUNT_ID>:runtime/<ORIGINAL_RUNTIME_ID>"
)
```

As a result, the "Agent Session Started" GitHub comment displays the wrong Runtime ARN. LEARNINGS.md rates the impact "Cosmetic only, but confusing."